To find the mail under a Gmail label, a skill should search on the label's display name and not its ID, writing queries such as `label:Leads`, `label:AP` or `label:Support`. When the name has several words, it goes in quotes: `label:"Client work"`. Before the search, `list_labels` serves to verify the label's existence and its message count. This procedure is the label rule in the Gmail inbox traps guide of Anthropic's Small Business plugin.